An online garden shop has a chat assistant whose replies appear in fixed-size cards. After moving it to Claude Sonnet 5, the developer notices uneven output. A question about a pot's diameter gets one line, while a request to compare approaches for reviving a shaded lawn overflows the card.

This is how Claude Sonnet 5 is expected to behave. The model does not default to one fixed level of verbosity. It calibrates the length of each response to how complex the task is, which usually produces shorter answers for simple lookups and longer ones for open-ended analysis.

Where a product relies on a particular style or amount of output, as the card layout does, the prompts might need tuning. To shorten replies, the developer can add this to the prompt:

```text
Provide concise, focused responses. Skip non-essential context, and keep examples minimal.
```